A developer generating full training manuals for restaurant staff sets a very high `maxTokens`, the cap on output length, and waits for Claude's entire answer in one piece. From the office network, some of these Java calls die with no reply at all.

Streaming, where output arrives incrementally, is the better fit for longer-running requests in the Anthropic Java SDK, and a large `maxTokens` value without it should be avoided. Some networks drop connections that sit idle for a while, so the request can fail or time out without any response from Anthropic. The SDK periodically pings the API to keep the connection alive, which reduces the impact of such networks but is no substitute for streaming here. Non-streaming requests also time out after 10 minutes by default. The manual generator should switch to a streaming request.